The event inbox, an always-on agent's durable list of events, should be the source of truth, according to Anthropic's guide "Building always-on agents." A worker, the service that reads the list and starts runs (periods of agent work), should pull the latest events from the inbox first when it is woken. If it dies mid-run, a new worker can then pick up the same event and retry. The guide also says the worker should batch pending events. Several messages sent in a row by a user can be merged into a single run, so the agent replies only once.